When an M5Stack device already has its firmware and only the apps need to be pushed or refreshed, flashing again is unnecessary. Two things are supplied: the serial port that `detect.py` reported during the most recent full onboarding run (examples are `COM3`, `/dev/ttyACM0` and `/dev/cu.usbmodem1101`), and the apps to copy, given either as `buddy` or as a path to any directory of `.py` files. The m5-onboard skill of the cwc-makers plugin handles this case with `install_apps.py`:

```
python3 scripts/install_apps.py --port <PORT> --src buddy
```